An engineering manager notices that two developers on his team closed very similar tickets with Claude Code, yet one of them spent far more than the other. Both fixes shipped and both work, so he wonders whether a gap like that is even plausible.

According to Anthropic's on-demand webinar "Maximizing Value from Claude Code", it is: "The same completed task can cost two very different amounts depending on how you are using Claude Code." The finished result does not fix the cost, because the way of working matters too. The webinar looks at what sets the price of a token and what sets the number of tokens sent. For the manager, the practical step is to compare the two developers' habits and settings, including the model and effort level they chose, how they handled long sessions, and how much context they carried on every turn.